A currency-splitting app for group trips keeps one small test file beside each module. Its maintainer likes that the Claude Fable 5.1 agent tries out its work with throwaway scripts, but dislikes seeing those scripts arrive in the commit as permanent tests.

Checking work and committing tests are treated separately in Anthropic's scope prompt for Claude Fable 5.1, an instruction that trims unrequested extras:

```text
Verify your work however you like; scratch scripts and quick checks need not be kept. Commit tests only where the task asks for them or this repository already keeps tests for this kind of change, sized like the neighboring test files — roughly one focused test per stated behavior — and don't turn scratch checks into additional permanent test files.
```

Verification stays unrestricted. Committed tests need one of two reasons: the task requests them, or the repository already tests that kind of change. This repository does, so a task stating two behaviors calls for about two focused tests, similar in size to the files next to them.